**Planning warehouse columns for Claude Code data**

*Before I request access, I'd like to sketch a table. What categories of numbers will the Claude Code Analytics API give me, and at what granularity? Is spend in there?*

Plan for daily data broken out by user. The Claude Code Analytics API, which serves organizations on the Claude Platform and takes a Console Admin API key, covers six kinds of metrics:

- sessions
- lines of code
- commits
- pull requests
- tool acceptance
- estimated cost by model

So spend does appear, split by model, but it is an estimated cost, and your column name should say so. Take the exact field names from the response schema in the Claude Code Analytics API reference.